The decision to progress to build in Claude Academy's AI-native SDLC playbook always rests with a human teammate. The product owner decides whether spec.md (the requirements and design spec Claude wrote) and intent.md (the request behind it) move forward. For anything the organization classes as higher risk, the product owner consults a technical lead. Accepting the spec is the event that starts the plan mode play in Stage 3: Build.